Estimating a project for next quarter, a product manager asks how much there is to build against in Zoom's AI Companion API. She expects a long list of calls and wants a count before she books engineering time.

The count is small. The Zoom plugin in Anthropic's knowledge-work-plugins repository has a rest-api reference, `ai-companion.md`, whose coverage table reports 1 endpoint operation, 1 path template and 1 tag. An operation is an HTTP method on a path, a path template is a URL pattern with placeholders, and a tag is a label that groups operations. The single tag is named Archive, and its one operation is `GET /aic/users/{userId}/conversation_archive`.

The reference says it mirrors the official Zoom API Hub OpenAPI document for this product area, so the numbers describe that document as the plugin mirrored it.